**Deny Spend Limit Increase Request**

Deny Spend Limit Increase Request is the Claude API's beta organization endpoint for denying a pending spend limit increase request. The call is a `POST` to the request's path with `/deny` appended, where `{spend_limit_increase_request_id}` identifies the request. It is one of two endpoints in the resource that decide a pending request, the other being Approve Spend Limit Increase Request.

```
POST /v1/organizations/spend_limit_increase_requests/{spend_limit_increase_request_id}/deny
```